**My worry is that Claude will treat every reserve change as an error. What does its review brief actually look like?**

In Claude Academy's Personal Auto BI example, the brief keeps broken formulas apart from real movements, and it names the exact cells to check. Three formula issues were flagged for fixing:

- Triangles!K47 held a hard-coded 0.987 development factor.
- Roll-forward!E22 referenced the wrong column, pulling AY 2023 paid-to-date from AY 2022.
- BF Method!D38 still used the prior 1.012 tail factor, although the input tab had been updated to 1.015.

Separately, it listed one movement to explain: IBNR up $9.6M (+12%), driven by AY 2024 claim count emergence running 8% above expected and an LDF refresh. The brief called both drivers real movements that only need narrative in the filing.